# Change review: relocating the `acme-internal` marketplace

**Proposed change for Claude Desktop on 3P**

> Monday: edit `url` on the existing `allowedPluginMarketplaces` entry so it points at the new git server. Rename the catalog to `Acme-Internal` while we're there. If reviewers want `expectedName`, add it and strip it out on Friday.

**Comment 1: the edit alone uninstalls plugins.** A plugin marketplace is the `marketplace.json` catalog that lists our plugins. Claude Desktop treats an entry whose `repo`, `url`, or `path` changed as a different marketplace and uninstalls the old one's plugins. Delete the old entry and add the new one in one configuration change, with `expectedName` set.

**Comment 2: drop the rename.** The new `marketplace.json` must keep the same marketplace `name` and the same plugin names, and `expectedName` must equal that `name` in the same letter case. Use `acme-internal` in both places.

**Comment 3: missing prerequisite.** All devices need Claude Desktop 3.6556.1 or later before the change ships.

**Comment 4: don't remove `expectedName` on Friday.** A laptop that hasn't loaded the new source by then would remove the old marketplace and uninstall its plugins. Leave it set.

**Comment 5: add two failure cases to the plan.**

- A device that can't fetch the new source, or rejects it, stops loading this marketplace's plugins and shows the reason in a banner on the **Plugins** page. The plugins return once the fetch succeeds, although a plugin installed by a version before 1.44121.0 may need a reinstall.
- If Claude Desktop drops an entry in `allowedPluginMarketplaces` as invalid, the move waits. Plugins already installed from the old source keep loading until we correct the entry.